A freelancer building an event-ticketing agent belongs to both his own organization and a client's on Claude Platform. He wants to start local work with Claude Managed Agents (beta) without pasting a secret into his terminal, and he wonders when he gets to say which account the work belongs to.

Signing in with Anthropic's `ant` CLI handles both. With the CLI installed, he runs:

```bash
ant auth login
```

His browser opens. On the first sign-in he selects an organization, a step that applies because he belongs to more than one, and then he selects a workspace. Here he picks the client's organization followed by the workspace for the project. A developer with only one organization just selects a workspace. This CLI sign-in is the recommended method for local development.